Over a year, a warehouse-inventory team has customized its agent server's folder. It added a few files of its own and tweaked some that shipped with the product. For the update, a developer suggests copying the entire old folder over the new one.

In a Docker Compose upgrade of self-hosted Claude Managed Agents, the two kinds of file get different treatment. Files that the team added to the old Compose directory are copied over. In the team's own Compose files, relative paths need a check, to confirm that they still work from the new location.

Files that came from the old archive and were edited are not copied. The developer repeats those edits in the new release's versions, because copying the old files would discard the new release's changes. The exceptions are `.env` and `compose.config.yaml`, the settings files that the standard procedure copies across.